`RunToCompletion()` suits simple one-shot usage of the beta tool runner in the Claude API's Go SDK: it runs until Claude produces a final response and returns a `*BetaMessage`.

```go
message, err := runner.RunToCompletion(context.Background())
if err != nil {
    log.Fatal(err)
}
```

Two other methods on the same runner offer finer control. `All()` is an iterator for processing each message in the conversation, and `NextMessage()` moves the run forward step by step.